**Self-test: defaults on a self-hosted Claude Managed Agents server**

Cover the answers and decide whether each statement is true.

**1. Setting `mcp.max_result_bytes` to `16777216` lets a session keep a 16 MiB MCP tool result.**
False. The setting is the most bytes of one MCP tool result that a session keeps, and its default is `8388608` (8 MiB). A response above 8 MiB is refused no matter how high the value goes. The value can go down to `1024`, and the server drops whatever exceeds it.

**2. Writing `egress.swap_header_names` with one custom header keeps `Authorization` working.**
False. These are the request headers in which the egress gateway can insert a credential's value. `Authorization` is the default, and your own list takes its place, so add `Authorization` yourself.

**3. The server's gateway listener binds to all interfaces if you leave it alone.**
True. `egress.gateway_listen` defaults to `:8410`. This second listener serves the egress gateway and nothing else. Like the header list, set it only together with `egress.gateway_enabled: true`.

**4. Every deployment that issues agent tokens must set `agent_identity.jwks_uri`.**
False. The discovery document of the issuer gives `<issuer>/.well-known/jwks.json` as the key set URL by default. Set the value only when the key set lives somewhere other than under the issuer URL, and hand it to `export-issuer` as well. Whenever a key changes, refresh the key set at each URL that serves your keys.

**5. An `actor_sub` claim shows that a person approved the tool call.**
False. With `agent_identity.actor.enabled` at its default of `true`, the server adds `actor_sub` (the subject of the session's creator) and `actor_iss` (the `issuer_url` of the `auth.issuers` entry used at sign-in). Neither one signals approval.